When a member's older Cowork tasks that ran on their computer open read-only and the scheduled tasks on that computer stop, the behavior matches Cowork being off for the member's role or for the whole Claude Enterprise organization. To avoid this during a move to Chat and Cowork unified (the new unified Claude experience), admins leave Cowork enabled at both levels for as long as members need those tasks. The relevant capability is Cowork; these local tasks don't depend on Cowork in the cloud.